**Replacing the Claude Desktop SSH settings folder on a host. We don't want any time limit. What goes in the new `settings.json`?**

Nothing: you delete the file. The commands that build the replacement folder, `/etc/claude-desktop-ssh.new`, write a `settings.json` that holds the time limit as `unattendedLimitMinutes`. For no limit, remove that file as root in a terminal on the host:

```bash
rm -f /etc/claude-desktop-ssh.new/settings.json
```

Do this after you create the new folder and before you swap it in for `/etc/claude-desktop-ssh`. Check the path as you type it, because the file to remove is the one in the `.new` folder.